Esteban promised his department a typical and a worst-case figure for how long Claude Code sessions wait in line. His current method is a spreadsheet of timestamps that colleagues send him.

Since his Claude Code self-hosted environment (public beta, Team and Enterprise plans) runs the orchestrator, the process that starts runners as sessions queue, the data already exists as a Prometheus histogram: `claude_code_self_hosted_orchestrator_session_queue_wait_seconds`. It records the seconds each session waited in the queue before the orchestrator claimed it for spawn, based on the queue-wait timestamp that the control plane sends with each spawn request. It is the series to use for p50/p99 queue-time alerting. Pre-warming spawns aren't sampled.

To see waits by why a runner was needed, he can use `claude_code_self_hosted_orchestrator_session_queue_wait_by_reason_seconds{reason}`, which splits them by spawn reason, such as `resumed`. That second histogram requires Claude Code v2.1.328 or later.